"If the AI is truly coding, it doesn't need a coding editor, so what does that look like?" The question expresses a belief that traditional coding environments could disappear as AI takes over implementation details and people spend their time on conversations, problem solving and whiteboarding. It comes from Nicole Hedley, Headstart's co-founder, describing her vision of the future in Anthropic's customer case study on Headstart, an AI-native software development company that uses Claude.